**Q: If the ad-manager skill suggests five changes and I say "sounds good, do the plan," that covers all five, right?**

No. In Anthropic's small-business plugin, the ad-manager skill's Change Playbook sets the rule "One change, one block, one yes." The block is the short dollars-first summary shown before a change is made, and each change gets its own. Changes are never bundled, on the reasoning that an owner approving "the plan" has not approved five separate spends. You would be asked five times, once per change. A yes also expires: if the conversation moves on to something else and later returns to that change, the skill tells Claude to ask you again before making it.